An analyst at a small research shop wants Claude to check large prediction market bets for him every morning. Before he sets anything up, his manager asks two things: which subscription the team needs, and whether heavy use could hit a limit.

Both answers are in the terms of the Polywhaler plugin for Claude, which brings whale trades from Polymarket and Kalshi into a conversation. The plugin requires a Polywhaler account on the Quant plan. Usage is counted by tool call: each tool call counts as one request against the account's daily API quota. The unit is therefore the call, not the question. If answering one of his questions involves a call to list_trades and then a call to get_wallet, that uses two requests. He can plan the morning routine by counting the tool calls it involves and comparing that total with the account's daily quota.